Some of the tokens that count toward a user's token limit in Claude Desktop on third-party (3P), and some of what the organization pays its inference provider, can come from security checks. In these checks, the text of a skill's or plugin's files goes to a Claude model on the organization's own provider, under the credential already used for that user's sessions. These requests are the scans made by skill scanning, the feature that looks for malicious skills and plugins.